When the Agent SDK for Python calls a custom tool, it hands over the tool's inputs together in one dictionary. A tool with `channel` and `message` inputs therefore declares one `dict` parameter and looks both values up inside it. The function also has to be asynchronous, so a plain `def` does not meet the requirement.

```python
async def send_slack_message(args: dict) -> dict:
```

Both rules, `async def` and a single `dict` argument, apply to any function placed under the SDK's `@tool` decorator.